**Two settings behind the batches download UI**

The visibility of the batches download UI and the list of workspaces enabled for it are reported separately by the Compliance API (`GET /v1/compliance/activities`). Visibility takes one of four strings, `"all"`, `"none"`, `"selected"` and `"unspecified"`, and can also be null:

```json
{
  "type": "batches_download_ui_visibility",
  "current_value": "selected",
  "previous_value": "all"
}
```

The workspace list is a string array of IDs, and its changes carry the type `batches_download_ui_enabled_workspace_ids`. Either entry arrives within the `updates` of a `ClaudeOrganizationSettingsUpdated` activity.